Weeks after a sync job reported success, a developer at a biotech company tries to unpack a saved plugin build and finds the zip file truncated. The job had treated HTTP `200` as proof of a complete file. With the Plugins API for Claude Enterprise organizations, that status is not enough: an incomplete download from `GET /v1/organizations/plugins/{plugin_id}/versions/{version}/content` can still have the status `200`. Comparing byte counts is not an option either, because the response does not state the archive's size.

The check that works is opening the archive. After each download, have the job open the `.zip` file, and mark the version as saved only when it opens. A version's files never change, so if the file fails to open, the job can request the same version ID again using its `read:plugins` key.